**What each listed environment tells you**

To identify an environment in the example reply from the Claude API's beta `GET /v1/environments` call, read `id` (a value like `env_011CZkZ9X2dpNyB7HsEFoRfW`), `name` and `description`. Time information sits in `created_at`, `updated_at` and `archived_at`, the last of which is null there. Settings are under `config`, and `metadata` is an empty object. Two more fields remain:

```json
"type": "environment",
"scope": "organization"
```

Together these ten fields make up the sample environment object in the `data` array of List Environments.